**Agent resources stopped working after signing in as admin**

You signed in again to manage workspaces with the Anthropic Terraform provider on the Claude API, and the same login no longer handles your Claude Managed Agents resources. The cause is the sign-in scope. Managed Agents resources rely on a login's default scopes, and those are swapped out when you request the admin scope that organization resources need. The option responsible is `--scope org:admin`. A login with the default scopes is the one to use for agents.